Amara runs fundraising for a small museum. She has given Claude one set of reusable instructions for donor reports and another for the museum's visual style. Wanting styled reports, she considers adding a line to the first set telling it to call the second by name.

Both sets are custom skills, folders built around a skill.md file, and skills can't explicitly reference other skills. She doesn't need the link, because Claude can use multiple skills together automatically, which lets skills build on each other.

Amara leaves the two skills separate, enables both in her skills list, and makes sure each description says when it applies, since Claude uses descriptions to decide what to invoke. Then she asks for a donor report in the museum's style. Skills need code execution enabled and are available on Free, Pro, Max, Ultra, Team and Enterprise plans.